Teams that use self-hosted sandboxes with Claude Managed Agents (beta) and want the agent to handle only placeholders, not real secrets, can run their own proxy. The proxy's job is to replace each placeholder value with the actual secret at egress. This stands in for a vault feature that self-hosted sandboxes do not support yet: the `environment_variable` credential type.